**Q: My Claude API agent makes lots of tool calls and takes forever to finish. Can I speed it up?**

Look at Programmatic Tool Calling (PTC). In regular tool calling, each tool invocation passes back through the model, and those round-trips add up over a long task. Under PTC, Claude writes code that runs in the Code Execution environment and makes the tool calls from there. Removing the per-call trip through the model substantially reduces end-to-end latency.

The gain applies to tasks that need multiple tool calls. Pulling an expense report for every member of a department is a typical case: the same tool has to be invoked once per employee, and with PTC those invocations come from code that Claude wrote.